# Questions about spans for session resources and threads

In the Sessions API for Managed Agents, a session has resources and threads with their own endpoints. The Claude API and the Anthropic SDK trace requests to them as OpenTelemetry spans in the `anthropic.sessions.<method>` family.

**Which span shows a resource being added?**
`anthropic.sessions.resources.add`, for `POST /v1/sessions/{session_id}/resources`. A `GET` on that path is `anthropic.sessions.resources.list`.

**What about requests for a single resource?**
On `/v1/sessions/{session_id}/resources/{resource_id}`, `GET` gives `anthropic.sessions.resources.retrieve`, `POST` gives `anthropic.sessions.resources.update`, and `DELETE` gives `anthropic.sessions.resources.delete`.

**How do I tell which resource a span concerns?**
Read `anthropic.session.resource.id`. It is the ID of the resource that the method acts on, and for `anthropic.sessions.resources.add` it is the ID of the new resource.

**Which spans cover threads?**
There are five:

- `anthropic.sessions.threads.list`: `GET /v1/sessions/{session_id}/threads`
- `anthropic.sessions.threads.retrieve`: `GET /v1/sessions/{session_id}/threads/{thread_id}`
- `anthropic.sessions.threads.archive`: `POST /v1/sessions/{session_id}/threads/{thread_id}/archive`
- `anthropic.sessions.threads.events.list`: `GET /v1/sessions/{session_id}/threads/{thread_id}/events`
- `anthropic.sessions.threads.events.stream`: `GET /v1/sessions/{session_id}/threads/{thread_id}/stream`

The last path ends in `/stream` with no `/events` segment, although the span name contains `events`.

**Where is the thread's ID?**
It is in `anthropic.session.thread.id`, which identifies the session thread that the method acts on.

**What else is on these spans?**
Each one has the session attributes. The span from the SDK also has the attributes of every SDK span for a request, and so does the SDK's `anthropic.messages.batches.<method>` span for Message Batches API requests.